**Q: My rule of thumb has always been that Claude through AWS means fewer features, later. Still true?**

That rule doesn't describe Claude Platform on AWS. It offers the full Anthropic platform through your AWS account, including the Messages API, Agent Skills, code execution and beta features. New features typically become available the same day as on the first-party Claude API. "Typically" matters, since some feature limitations apply, so check that a feature you depend on is covered.

Amazon Bedrock has different timing. Both of its offerings, `bedrock-mantle` and `bedrock-runtime`, get features according to the Amazon Bedrock release schedule. A developer who wants Anthropic's platform features with AWS access and billing is the one Claude Platform on AWS suits.